A developer who runs Claude Code with an API key sends traffic that is treated as Claude API traffic for audit purposes. Like prompts, completions and data embedded directly in inputs to `api.anthropic.com`, that content produces an `anthropic_access` event when an Anthropic employee views it. Work sent through the Message Batches API or the Files API falls outside this coverage, just as it falls outside zero data retention (ZDR). The Claude Platform feature that draws these lines, once enabled for an organization, is Access Transparency.